Temperature and prefilled assistant messages are among the settings taught in later lessons of Claude Academy's "Building with the Claude API" course, and newer Claude models and newer versions of the Anthropic Python package reject them. Switching to something newer partway through would therefore cause those lesson settings to be refused. The course asks learners to stay on one combination from start to finish: the `anthropic` package below version 1, written `anthropic<1`, and the model `claude-haiku-4-5`.

```python
model = "claude-haiku-4-5"
```